**Handoff note: testing an MCP entry that sends two credentials**

To the engineer taking over the tickets integration on our self-hosted Claude Managed Agents server:

The agent's MCP server entry sends both a vault credential and an agent token, the short-lived JWT that our server signs to name the agent.

```yaml
mcp_servers:
  - type: url
    name: tickets
    url: https://mcp-gateway.example.com/tickets
    agent_token_header:
      audience: https://mcp-gateway.example.com
```

With this field, the vault credential travels in `Authorization` and the token travels in `Agent-Identity-Token`.

**Testing the token.** One run of `cma-server check-gateway` exercises one header, and without a flag that header is `Authorization`. Our token uses the other header, so add `-agent-token-header`:

```bash
./cma-server check-gateway -config check-gateway.yaml -agent agent_011CYm1BLqPXpQRk5khsSXrs \
  -url https://mcp-gateway.example.com/tickets -agent-token-header
```

**What the run can't tell you.** No vault credential accompanies the command's requests. If the gateway demands that credential before it lists tools, every run fails, and the way to test it is in a session. A further question stays open after both tests: does the gateway refuse a vault credential that comes with no token? Only the gateway's owner can confirm that, so get their answer.

**Where the vault credential's secret is stored.** Our settings file has no `secret_store` section yet, which means that the secret sits in the server's database. Adding the section sends the secret of each new vault credential to a secret manager, under a name prefix that we reserve, and leaves a reference in the database. The choices for `secret_store.type` are `aws_secrets_manager` for AWS Secrets Manager, `gcp_secret_manager` for Google Cloud Secret Manager, `azure_key_vault` for Azure Key Vault, and `hashicorp_vault` for HashiCorp Vault.